**Q: Our Claude Code self-hosted runner has a custom `git` script installed in place of real git, and it rejects anything it doesn't recognize. Sessions started failing after an update, and plugin installs too. Related?**

Very possibly. Claude Code 2.1.345, released December 10, 2026, made a breaking change to what Claude Code passes to git on self-hosted runners. The release notes warned about your exact arrangement: when your own `git` script stands in git's place and blocks what it doesn't know, both sessions and plugin installs can fail. Look at what the script is rejecting, because a list of accepted input written against an earlier version may not cover what Claude Code passes from 2.1.345 on.